**Forced tool use, parallel calls, strict schemas on Claude Models on Google Cloud (Anthropic managed): which are beta?**

None of those three carries a beta label. On this offering, which is the Claude API run by Anthropic and accessed through a Google Cloud project, the following are available without one:

- Forced tool use
- Parallel tool use
- Programmatic tool calling
- Message streaming, including fine-grained tool streaming
- Structured outputs, including strict tool use and typed structured output helpers

The beta features in this area are the MCP connector, the client-side MCP helpers and the tool runner. Before you rely on any of these with a particular model, check **Availability** on the feature's page, which shows the models that support it.